**"Set project instructions" in Claude**

"Set project instructions" is the control for telling Claude how to behave and respond within a project. Click it, write the instructions, and then click "Save instructions." Claude uses the saved text for all the chats in that project. For example, an instruction to answer in short paragraphs would apply to each of the project's chats without being retyped in them.